A bakery production supervisor is drawing up next month's shifts. Three of her bakers have mentioned days away, and she needs to know who has asked for what and when people will be out. She also wants to check her own remaining days and whether the request she filed last week went through.

UKG Bryte, a Claude marketplace plugin that brings an organization's UKG HR and workforce data into Claude, can read both kinds of information. For any user it reads time-off balances, accrual history (the record of time off earned) and request status. For managers it also reads team balances, team requests and time-off schedules. As a manager, she can review her team's schedule of absences while planning shifts, then check her own balance and request. What appears is limited to what her UKG permissions allow.